**Q: My uncle has a case pending in India, and someone mentioned a WhatsApp service from Adalat AI. What can a person do with it?**

Adalat AI, a legal-tech nonprofit, launched a WhatsApp chatbot built on the Claude API. Anthropic's case study calls it India's first AI-powered national case information helpline and says that anyone in the country can use it. A user can search for their court case, check its status, review the case history, see the next hearing date and download orders. All of this happens inside WhatsApp, a platform that, according to the case study, more than 500 million people in India already use daily. The chatbot also uses Claude to summarize and translate court documents.